**Renaming a Claude API user profile**

To rename a user profile, which represents an end-user or another entity served by a platform, send the new text in an update request. The text needs at least 1 character and can have at most 255, so an empty string is too short. Updates that skip the field keep the existing name. The field is `name` (optional, string or null), sent in the body of Update User Profile at `POST /v1/user_profiles/{user_profile_id}`.